`tasks_collaborator:read` and `tasks_collaborator:read:admin` are classic Zoom OAuth scopes associated with the "Get collaborators of a task" API. Their write counterparts, `tasks_collaborator:write` and `tasks_collaborator:write:admin`, are each associated with "Add collaborators to a task" and "Remove collaborator from task". The Zoom plugin in Anthropic's knowledge-work-plugins repository lists the four scopes under Tasks in its file `skills/oauth/references/classic-scopes.md`.